**Token profile of the Claude citations feature**

The citations feature, which makes Claude API responses point to supporting passages in supplied documents, affects the two token counts differently. On the input side, enabling it brings a slight increase, which has two causes: additions to the system prompt and the chunking of documents. Chunking divides a document into the smallest units that can be cited. On the output side, the feature is very efficient with tokens.